Oliver, who maintains tooling for a research lab, put a Claude Code worktree (a separate git working directory for one session) on the lab's network share. When he tries to resume the session, the message includes the words `its recorded path`.

This wording has two recoveries, taken in order. Oliver first checks whether he can open every folder along that path. If one of them is closed to him, he restores his access to it.

If access is not the problem, he recreates the worktree at a local path, because Claude Code does not resume into a worktree located at a network path. Oliver can open all his folders, so he sets up the worktree on his local disk, after copying out the changes he needs from the old directory, which stays where it was.